# Administrator's runbook: CMEK and the Compliance API on Claude Platform on AWS

Two administrative features of Claude Platform on AWS, the Anthropic-operated Claude API accessed through AWS, combine the Claude Console with AWS permissions.

## Customer-managed encryption keys (CMEK)

1. **Pick an eligible key.** Only AWS KMS keys work. Registration is not possible for Google Cloud KMS or Azure Key Vault keys.
2. **Confirm its placement.** It has to be a single-region KMS key, held in the AWS account and region of the workspace that it will be attached to.
3. **Edit the key policy** so that it grants access to the service principal `aws-external-anthropic.amazonaws.com`.
4. **Register the key** in the Claude Console. The external key endpoints are an alternative, and IAM actions authorize calls to them.
5. **Attach the key to the workspace,** using either route.

No validation step sits between steps 4 and 5. The attach call runs an encrypt/decrypt round, and that round is the validation. A successful registration therefore says nothing about whether the key policy is correct. A mistake made in step 3 shows up at step 5, so review the policy when an attach fails.

## Compliance API

1. **Confirm both permissions.** The person enabling the API needs the Admin role and the `UpdateComplianceSettings` IAM action.
2. **Turn the Compliance API on** in the Claude Console.
3. **Use AWS credentials** to read its Activity Feed once it is on. The same holds for the Safety Cases API, which is in beta.